**What an MCP client sends to start listening for notifications**

To open a notification channel, a Model Context Protocol (MCP) client supplies two things in params. The first is `_meta`, holding the protocol version (`io.modelcontextprotocol/protocolVersion`), the client software's identity (`io.modelcontextprotocol/clientInfo`) and its capabilities (`io.modelcontextprotocol/clientCapabilities`). The second is `notifications`, a required object that selects the notification types to receive. With `method: "subscriptions/listen"`, this message is the `SubscriptionsListenRequest` of SEP-2575 ("Make MCP Stateless", Final, created 2025-06-18). Changes after finalization appear only in the current specification.